# Self-check: projects and project documents in the Claude Compliance API

Each question concerns a 404 response with type `not_found_error`. Answer before reading on.

**1. A log line reads `No project document found with the provided id, or it has already been deleted.` Which call produced it?**
It came from `DELETE /v1/compliance/apps/projects/documents/{document_id}`. The document content and metadata endpoints use the shorter `No project document found with the provided id.`

**2. Which kind of ID does that error concern?**
It concerns text project documents, identified as `claude_proj_doc_...`, and means that the ID does not exist or was deleted. Project files are outside the scope of this error.

**3. How do you confirm that the document was deleted?**
Call `GET /v1/compliance/apps/projects/{project_id}/attachments` for the current attachments. A document that is absent from the result was deleted.

**4. A colleague wants the deleted document's name. Can the Activity Feed supply it?**
No. The `claude_project_document_uploaded` record shows who uploaded the document, when, and to which project, and it omits the name.

**5. Now the project itself returns 404. Is its history lost?**
No. The Activity Feed keeps exposing the project's lifecycle events after the project is gone, so you can reconcile the ID against recent `claude_project_created` or `claude_project_deleted` activities.

**6. Does every deleted project have a `claude_project_deleted` activity?**
No. A project that the organization's retention policy deletes leaves no such activity in the feed, so a missing event is not evidence that the project survives.